**What do I put in my dependency file for anthropic v1?**

Follow the style that the file already uses. For the `anthropic` Python SDK 1.x, the options are:

| Style | Requirement |
|---|---|
| Range | `anthropic>=1,<2` |
| Compatible release | `anthropic~=1.0` |
| Poetry compatible release | `^1.0` |
| Exact pin | `anthropic==<latest 1.x>` |

For the exact pin, replace the placeholder with the newest published 1.x release, which `pip index versions anthropic` will list.

After editing the requirement, regenerate the lockfile with the tool that your project already uses: `uv lock`, `poetry lock`, `pip-compile` or `pipenv lock`. The environment also has to run Python 3.10 or newer, since 1.x requires it.